**Where self-hosted environment work sits in the SDK**

Self-hosting an environment for Claude Managed Agents (beta) brings in a group of calls beyond the usual ones that create, retrieve, update, list, delete and archive environments. This group concerns environment work, and it has a path of its own one level below the environments resource. In Python and TypeScript that path is `client.beta.environments.work`, which provides `poller`, `stats` and `stop`.